The triage-nda skill in Anthropic's legal plugin lists several further reasons to rate a non-disclosure agreement (NDA) YELLOW, its counsel-review class for NDAs that are not fundamentally problematic. They are governing law in an acceptable but non-preferred jurisdiction; minor asymmetry in a mutual NDA, such as one party having slightly broader permitted disclosures; marking requirements that are present but workable; a return/destruction clause lacking an explicit retention exception, which is likely implied but should be added; and unusual but non-harmful provisions, such as an obligation to notify of a potential breach.